**Can someone paste a full curl command for changing data controls on a Google Cloud project with the Claude API? I also can't tell where my settings go.**

Here is the example call for the beta Update Google-Managed Project Data Controls endpoint:

```bash
curl https://api.anthropic.com/v1/organizations/providers/google/projects/$PROJECT_NUMBER/data_controls \
    -H 'Content-Type: application/json' \
    -H 'anthropic-version: 2026-10-21' \
    -H 'anthropic-beta: google-managed-data-controls-2026-09-01' \
    -H "Authorization: Bearer $ANTHROPIC_API_KEY" \
    -d '{}'
```

Your settings replace the `{}` after `-d`. Send `cmek` (the customer-managed encryption key control), `storage` (the customer-owned storage control), or both; a control you omit stays as it is. For instance, `-d '{"storage": {"type": "disabled"}}'` turns storage off and removes every region's bucket. The credential must identify a user or service account, since an Admin API key gets a `403`.